**Q: I'm trying Claude Managed Agents for the first time. Can I just start a session with a model and a system prompt and skip the agent step?**

No. A Managed Agents session, which is one run with its own container, needs the ID of an agent that already exists. The agent is the persisted configuration object, and creating it comes first in every setup, with no exceptions.

The settings you want to pass are top-level fields on `POST /v1/agents`: `model`, `system`, `tools`, `mcp_servers` and `skills`. Make that call, take the ID from the response, and then send `POST /v1/sessions` with the agent reference:

```json
{"agent": "agent_abc123"}
```

If you find yourself writing `model` or `system` as top-level fields of `sessions.create()`, move them to `agents.create()`.